A scenario in a condensed trial forecast report is to be described by what it assumes, and a component by what it is, not by the label the simulation model assigned. Parameter ids and symbols such as θ, K, W and R may not appear in the text either, since they count as "the model's own private vocabulary". That phrase and the ban come from `condense_part.md`, the prompt with which the Clinical Trial Forecast skill in Anthropic's anthropics/life-sciences repository has Claude shorten a report part.